**A Skill for brand design work**

A Skill can hold a branding workflow in reusable form once materials made with Claude have been refined to the user's satisfaction. The user has a conversation with Claude about creating a skill that captures the specific branding approach, then uploads style guidelines and reference documents to it. Future design requests apply this expertise automatically, with no need to explain it again.